**Prompts while editing a locally loaded Claude Code plugin**

An edit to a plugin's files can bring up a permission prompt in `plan` mode even when that mode is sending protected-path writes to the classifier. More generally, such edits follow the per-mode rules for protected paths, for example a prompt in `acceptEdits`. Starting with Claude Code v2.1.339, this protection covers the folder of an enabled plugin that loads in place from a local marketplace, or that plugin's components if Claude Code was started inside the folder.